**Three decisions behind a Claude API request**

Sending a request to Claude means answering three questions: which model should respond, how long the reply is allowed to get, and what the conversation contains. The answers become the `model`, `max_tokens` and `messages` parameters, in that order. The token figure is an upper limit on response length. All three are passed to one function, `messages.create`, shown here with the Anthropic TypeScript SDK, where `client` was created with `new Anthropic()`:

```typescript
const response = await client.messages.create({
  model: "claude-sonnet-5",
  max_tokens: 2048,
  messages: [{ role: "user", content: "Name three primary colors." }],
});
```